**My agent runs long conversations with Claude Fable 5.2 on Bedrock. I saw compaction is in beta on Bedrock, so can I use the background kind?**

Don't plan on it. Compaction is indeed marked beta for Amazon Bedrock in general, but Claude Fable 5.2 is served there only on the `bedrock-runtime` endpoint, and the general marking doesn't decide what this model gets.

Anthropic's docs leave Claude Fable 5.2 on Bedrock unlisted for four things in this area: on-demand compaction, background compaction, keep-tail compaction and the tool runner compaction helper. Claude Mythos 5.2 on Bedrock is missing from the same four. Design your agent so that it doesn't depend on any of them while it runs these models through Bedrock.